**How to tell that Snowflake is live in a Claude Tag channel**

Seeing Snowflake in the list of what Claude can access is the sign that a newly added Snowflake connector is live in Claude Tag. To get that list, ask Claude from a new thread, and pick a channel that has the connector turned on. The question to post is:

```text
@Claude what can you access from this channel?
```